**Q: So our developers sign in twice: once to our organization, then to Google Cloud inside Claude Code. I'm setting up a scheduled job on a build account. Does it need both, and will I have to redo the second one every time I renew the first?**

A: It needs both. Where the Enterprise Admin Console has Claude Code sign developers in with in-app Google, Workforce Identity, or Entra ID sign-in, a scheduled or CI job's account needs that in-app sign-in too. Run `/login` in Claude Code in the job's account.

Whether you redo it depends on timing. If `claude auth login` signs the same Claude account in to your organization again before the organization sign-in ends, the in-app sign-in stays. After the organization sign-in has ended, run `/login` again.